**Two comparisons behind `/pdf-viewer:fill-form`**

The `/pdf-viewer:fill-form` command of Anthropic's PDF Viewer plugin draws one comparison with outside tools and another between its own two modes.

*Live viewer against programmatic form filling*

The command argues for the live viewer on three grounds.

| Ground | What the command says the viewer offers |
|---|---|
| Visual confirmation | The user sees each value arrive in the right box, "not just a success message" |
| Unnamed or unlabeled fields | A screenshot of the rendered page shows what each field actually is |
| Easy correction | Values can be changed in the viewer or filled again |

*User-driven against AI-assisted*

Inside the command, the choice of approach depends on the form and on what Claude already knows.

| | User-driven | AI-assisted |
|---|---|---|
| Suited to | Simple, well-labeled forms | Complex forms, forms with unnamed fields, or cases where Claude has context for the values |
| Origin of the values | The user enters them | Claude infers them or asks the user |

The last cell covers a decision that is made field by field. For each one, the command tells Claude either to infer the value from conversation context, with name, date and email as its examples, or to put a question to the user. When Claude asks, it is to describe the field by the label that the user can see on the page, as in "the 'Date of Birth' box on page 1".

The two comparisons meet on unnamed fields, which are both a reason to prefer the viewer and a condition for choosing the AI-assisted approach.